Step 2 of capture-and-resume, the continuation request, is the only part of Messages API stream recovery that depends on the Claude model generation. On Claude 4.5 and earlier, that request includes the partial response as the beginning of a new assistant message. On Claude 4.6 and later, the partial response sits in a user message together with an instruction to continue. Step 1 (saving what arrived before the error) and step 3 (receiving the rest of the stream) are identical for both groups. Streams with structured outputs or strict tools are re-sent, not continued.